A cost engineer must price revision C of a housing. The only routing is for revision B, past jobs logged nearly identical hours, and the design-based estimate is unconfirmed.

The quote-build skill in Claude for Manufacturing draws hours from a ladder of rungs: current routing, closed-job actuals, confirmed design, first principles. An earlier revision's routing is shown as superseded and never prices the new one; hours come from the next rung. Actuals agreeing to within 1% are marked `probable_standard`, shown, and never ranked above a geometry-derived estimate. A geometry estimate still in `draft` supplies no hours without the estimator's say-so in the run, recorded on the internal sheet.

A Plant context value tagged `assumed` is used and labelled, and named as a variance driver where it explains more of a gap than the threshold.